**Checking a spreadsheet for formula errors**

To find inaccurate formulas, errors and common mistakes in a spreadsheet, a user can limit the check to a selected range, widen it to one sheet or run it across the whole model, with financial-model integrity checks like balance-sheet balance included. The skill that performs this audit is `audit-xls`, part of the Month End Closer plugin in the Claude marketplace.